**Since Claude wrote the plugin.json itself, I assume it's ready to go and I can push it without reading it. Right?**

No, read it first. When Claude exports a plugin you made with **Create with Claude** (in claude.ai or the Claude desktop app) as a folder for Anthropic's directory, the manifest, `plugin.json`, needs your review for two reasons. Claude may include fields that the manifest doesn't use, and it leaves placeholders, your name for example, that you're expected to fill in.

Unzip the folder, open `plugin.json` inside `.claude-plugin`, and compare it with Anthropic's "Write the manifest" guidance for plugins. Fill in the placeholders, and look over the README as part of the same review before you push to GitHub.